Structured outputs in the Claude API hold a response to a JSON schema, and each new schema has a one-time compilation cost. That cost appears as extra latency on the first request that uses the schema. Subsequent requests with the same schema draw on a cache that lasts 24 hours. Claude Opus 5.6 and Claude Sonnet 5.6 are a special case: they can compile the same JSON output schema again on a later request, and frequent compiling can return a 429 or 529 error.